**What has run, and where: the test record of the openshell-policy quickstart**

The openshell-policy quickstart in Anthropic's claude-quickstarts repository holds Claude Managed Agents sessions in NVIDIA OpenShell sandboxes to a signed ceiling on network access, using OpenShell's prover to check policies. Its README calls it a reference implementation, written to be read and adapted, and says it was tested with OpenShell 0.1.2 and its Docker driver only. The evidence falls into four levels.

**Run live, with an earlier version of the code.** The demo against the Managed Agents API in `auto-within-ceiling` mode ran on an Apple-silicon Mac with Docker Desktop and a containerized gateway. So did the kill switch on live sessions. Neither was run on the Linux machine.

**Run with the current code.** On Linux x86-64 with Docker Engine, real sandboxes were driven with `openshell sandbox exec`, and proposals were approved, rejected and left for a person with the real prover. `make enforce-check` ran there over plain HTTP, because that network intercepts TLS. It was not run on the Mac.

**Covered by tests only.** The `claude` review mode belongs here and should be treated as experimental. The admission check of web tools, MCP servers and listed agents was also exercised only by tests, against the SDK's types for the session's resolved agent.

**Not yet demonstrated.** The Run (production) phase uses the demo's dispatcher, prover and collector with `proposals: false`, but no demo walks through it yet.

The tests use a stand-in prover and run `../openshell/on-work.sh` for real against a stub `openshell`. One of them, `test_real_prover.py`, passes the shipped base policy and demo ceiling through the real `openshell-prover` whenever that program is on `PATH`, as it is in CI.